**Q: I saw something called Thumbtack in the Claude marketplace. Is that the plugin for finding people to work on your house?**

Yes. Thumbtack is a plugin listed in the Claude marketplace under the tagline "Find and hire local pros in Claude." The word "pros" there refers to local professionals who take on home projects. The plugin integrates Thumbtack into Claude, and its stated purpose is to help users take action on home projects. In practice, the listing describes asking Claude about repairs, maintenance or improvements, getting matched with local pros, and moving toward a hire within the same conversation. The marketplace page for Thumbtack has an "Add to Claude" link for adding it.